SEP-994 (created 2025-07-17) names three primary communication channels for the Model Context Protocol (MCP) project. Discord serves real-time or ad-hoc discussion among contributors. GitHub Discussions hosts structured, longer-form conversation. GitHub Issues holds actionable tasks, bug reports and feature requests. One exception applies: security-sensitive issues go through a separate process, which the project defines in `SECURITY.md`.